Subagents that were in the middle of their work used to be restarted after ten seconds if the user sent the parent Claude Code session to the background. From v2.1.203, Claude Code waited for the running subagents instead. The action that triggers this is the `←` keypress, which backgrounds a session into the research-preview agent view.